**`"summarized"` compared with `"updates"` on Claude Opus 5.6**

`"summarized"` is the `display` value that makes Claude Opus 5.6 return summaries of its reasoning as well as its progress updates, the longer text between tool calls. The two kinds arrive mixed together. The beta value `"updates"` covers only progress updates and keeps reasoning hidden. In Python, the Messages API `thinking` setting for both kinds is:

```python
thinking = {
    "type": "adaptive",
    "display": "summarized",
}
```